**Odd thing in our logs: a Claude conversation fell back to another model once, and the next few turns seem to go to that model directly. Bug?**

That's expected behavior, called sticky routing. It belongs to server-side fallback, the beta Messages API feature (`server-side-fallback-2026-07-01`) that retries a refused request on another model. Once a fallback has happened, later requests in the same conversation can be sent straight to the fallback model for about 1 hour. The purpose is to skip an attempt on the requested model that would probably be declined again. Read the response's `model` field to see which model replied on each turn. To continue the conversation, send the assistant turn back with its `fallback` block in place, and keep the beta and `fallbacks` on later requests.